# Questions and Answers: Content Worth Adding to CLAUDE.md

*Which kinds of content does the claude-md-improver skill recommend?*

The skill, included in Anthropic's CLAUDE.md Management plugin, has update guidelines that list five categories for a project's CLAUDE.md memory file. They are configuration quirks, testing approaches that worked, package relationships, gotchas and non-obvious patterns, and the commands and workflows discovered in the project.

*How should commands be written down?*

Each command gets a brief description, as in the guidelines' sample Build section. The stated benefit is that later sessions do not have to find the commands again.

```markdown
## Build

`npm run build:prod` - Full production build with optimization
`npm run build:dev` - Fast dev build (no minification)
```

*What counts as a package relationship?*

It is a dependency or ordering rule between parts of the code. The examples say that an `auth` module depends on `crypto` being initialized first and that import order matters in `src/bootstrap.ts`. Such notes are recommended because they carry architecture knowledge that is not obvious from the code.

*What is meant by a testing approach that worked?*

This category covers methods that proved effective in the project. In the guidelines' example, API endpoints are tested with `supertest` and the helper in `tests/setup.ts`, and mocking uses factory functions in `tests/factories/` rather than inline mocks. The reason given for recording these is that it establishes patterns that work.